**Q: I've written plenty of initiation reports, but I'm curious how Anthropic's initiating-coverage template breaks its bigger sections down. Which ones have subsections, and what are they?**

Three main sections carry subsections in the table of contents of the Equity Research Initiation Report Template, found in the anthropics/financial-services repository. Company Overview has four: Business Description & History, Management & Ownership, Products & Technology, and Customers & Go-to-Market. Financial Analysis & Performance has two, Historical Performance and Financial Projections. Industry Overview & Competitive Landscape has three, namely Market Size & TAM, Competitive Analysis and Industry Trends. The other main sections, such as Growth Outlook & Drivers and Valuation Analysis, appear in the contents as single entries.